`send_slack_message` is the example tool that Anthropic's agent-sdk-workshop uses to show how a Python Agent SDK tool is written. Its `@tool` decorator supplies a name, a description and a schema. The async function takes one dict, reads both inputs with `args.get` and an empty-string default, and returns through `_text_result`, the workshop's helper for text output. The body is a mock that posts nothing to Slack.

```python
@tool(
    "send_slack_message",
    "Send a message to a Slack channel. Use for notifications and alerts. "
    "Returns confirmation, does not wait for replies.",
    {"channel": str, "message": str},
)
async def send_slack_message(args: dict) -> dict:
    channel = args.get("channel", "")
    message = args.get("message", "")

    return _text_result(
        f"[MOCK] Would have posted to #{channel}:\n{message}"
    )
```